**Some web fetch failures seem unrelated to the link itself. Which error codes are those on the Claude API?**

Three codes describe limits or internal trouble, not the URL. `too_many_requests` reports an exceeded rate limit. `max_uses_exceeded` reports that the maximum number of web fetch tool uses was exceeded. In a Messages API request, that cap is the `max_uses` field of the tool definition:

```json
{
  "type": "web_fetch_20250910",
  "name": "web_fetch",
  "max_uses": 5
}
```

The third code, `unavailable`, means an internal error occurred. Each appears as the `error_code` inside a `web_fetch_tool_result` block whose content type is `web_fetch_tool_result_error`. The response status is still 200, and Claude continues the turn after receiving the error.